Chats, uploads, or other actions from before an organization first turned on Anthropic's Compliance API are missing from its activity history, because nothing is filled in retroactively. Entries with earlier dates can still appear if the organization is enrolled in Access Transparency, whose events get recorded even when the Compliance API is switched off. This no-backfill rule, along with its exception, governs the Activity Feed at `/v1/compliance/activities`.